**Two relatives each gave me a Claude gift subscription for my birthday. My plan is to enter both codes in one sitting and get one long combined stretch of access. That works, right?**

No, that plan won't work. Claude doesn't allow you to redeem multiple gift subscriptions at one time, and gift redemptions can't be stacked, so you can't pile the second gift on top of the first. Choose one of the two gifts to redeem, either through its email or link or by entering its code at claude.ai/gift/redeem on the web. Note the purchase date of the other one, because a Claude gift subscription expires 365 days after the date it was purchased.